Elise's software firm runs Claude on behalf of its customers and wants a customer's usage charged to that customer. She sets the billing option in the request, sends a test, and gets HTTP 400.

The Claude API's Messages API (`POST /v1/messages`) returns `user_profile_required` in `error.details.error_code` when a request sets `billing_policy.bill_to` to `"user_profile"` but names no user profile. Elise supplied this part of the body:

```json
{"billing_policy": {"bill_to": "user_profile"}}
```

That setting says a user profile should be billed, but not which one. The profile to bill is named in the `anthropic-user-profile-id` header, which carries the user profile ID to attribute a request to when acting on behalf of a party other than the caller's organization. Elise adds the header with her customer's profile ID.